**Q: Need a full curl command to rename a vault credential and set its metadata on Claude Platform on AWS.**

This command calls the beta Update a Credential endpoint on Claude Platform on AWS:

```bash
curl https://aws-external-anthropic.$AWS_REGION.api.aws/v1/vaults/$VAULT_ID/credentials/$CREDENTIAL_ID \
    -H 'Content-Type: application/json' \
    -H 'anthropic-version: 2026-10-21' \
    -H 'anthropic-beta: managed-agents-2026-04-01' \
    --aws-sigv4 "aws:amz:$AWS_REGION:aws-external-anthropic" \
    --user "$AWS_ACCESS_KEY_ID:$AWS_SECRET_ACCESS_KEY" \
    -H "x-amz-security-token: $AWS_SESSION_TOKEN" \
    -H "anthropic-workspace-id: $ANTHROPIC_AWS_WORKSPACE_ID" \
    -d '{
          "display_name": "Example credential",
          "metadata": {
            "environment": "production"
          }
        }'
```

`$AWS_REGION` appears twice, in the host name and in the `--aws-sigv4` string. Authentication is AWS SigV4 signing with your access key, secret key and session token, and the workspace travels in the `anthropic-workspace-id` header. In the body, `display_name` sets the human-readable name (1-255 characters). The `metadata` field is a patch, so this request upserts `environment` and preserves any keys you leave out. Setting a key to null would delete it.